**`items.auth.mcp_oauth.refresh`**

`items.auth.mcp_oauth.refresh` is the refresh token configuration of an MCP OAuth vault credential, if the credential supports token refresh, in the `anthropic_beta_vault_credentials` data source of the public beta Anthropic Terraform provider. It has five read-only attributes. `client_id` is the OAuth client ID used when refreshing the access token, `resource` is the OAuth resource indicator, and `scope` is the OAuth scope for the refresh request. `token_endpoint`, a Sensitive String, is the URL used to refresh the access token. `token_endpoint_auth` is a further nested attribute.

```text
items.auth.mcp_oauth.refresh.client_id
items.auth.mcp_oauth.refresh.resource
items.auth.mcp_oauth.refresh.scope
items.auth.mcp_oauth.refresh.token_endpoint
items.auth.mcp_oauth.refresh.token_endpoint_auth
```